**Turning on body injection for a credential made in the Console**

*Diagnosed it already: Console credential, API wants the key in the request body, auth fails. What's the fix in Claude Managed Agents?*

Environment-variable credentials created in the Console are header-only by default, so the placeholder in your request body passes through without being replaced by the vaulted secret. You have two ways to enable body substitution: tick body injection in the Console form, or `POST` the credential with this payload.

```json
{"injection_location": {"body": true}}
```

Updates merge fields individually, so `header` keeps its current value, and a running session picks up the change on its next operation. Do this only for services that need it, because bodies are often assembled from content the agent is working with and are the broader exposure surface.